Amara is building a research helper for a museum. It has to handle photos of objects, point back to the catalog passages it relied on, tackle harder questions carefully and reuse the same long reference text in many requests.

Her list maps closely onto the "Features of Claude" module of the Claude Academy course "Claude on Google Cloud". That module teaches extended thinking, image support and citations, followed by three lessons on caching: "Prompt caching", "Rules of prompt caching" and "Prompt caching in action". It ends with "Quiz on features of Claude", a 5-minute quiz that is number 6 of the course's 9. Amara should answer its questions for Claude Haiku 4.5, the model the course uses. The next lesson after the quiz is "Introducing MCP".